**Q: Scripts on our self-hosted Managed Agents worker can read the worker's cloud credentials, and changing that isn't possible right now. Are approvals on custom tools still trustworthy?**

Not from session events alone. Anthropic's TypeScript reference custom tool loop for Claude Managed Agents (`client.beta.sessions`) accepts the first processed `user.tool_confirmation` for a call from any sender. A script holding the worker's cloud credentials, an API key or a Claude API access token could therefore send the allow for its own call.

Since you can't put the credentials out of reach, add two steps to your client. First, record your user's answer before you send the `user.tool_confirmation`. Second, for a call whose `evaluated_permission` is `ask` (meaning it needs approval), run the tool only if your record allows it.